`use_cache` is an optional boolean on the `web_fetch_20260309` and `web_fetch_20260318` versions of the web fetch tool in Claude Platform's beta Messages API. It decides whether the tool uses cached content. With the value `false`, the tool bypasses the cache and fetches fresh content. Reserve `false` for two situations: the user has explicitly requested fresh content, or the tool is fetching rapidly-changing sources.

```json
{"type": "web_fetch_20260309", "name": "web_fetch", "use_cache": false}
```